**Where `storage_verification_failed` and related codes come from**

A Claude API response with status 400 whose `error.details.error_code` reads `storage_verification_failed`, `invalid_storage_arn`, `provider_not_allowed`, `grant_required`, `user_profile_not_found` or `organization_not_eligible` is one of the possible failures of `POST /v1/organizations/external_storage/{external_storage_id}/activate`. These six values are the method-specific codes with status 400 for that endpoint, the beta method called Activate External Storage. Its job is to verify a pending bucket in the organization's own cloud account so that the bucket becomes available.